**Worked example: counting active users with an analytics agent**

Anthropic's article "How Anthropic enables self-service data analytics with Claude" (June 3, 2026) uses the number of active users to show why a simple business question is hard for an agent.

**Step 1: Resolve the concept.** Three questions have to be settled before a count means anything. Which actions make a user "active"? Are fraudulent users included? What lookback window applies? A data model can offer hundreds of viable options out of potentially millions of fields, and an agent may be unable to choose the ones that best answer the question. The authors call this failure "concept <> entity ambiguity."

**Step 2: Shrink the candidates beforehand.** Anthropic's remedy begins in its data foundations layer, meaning the warehouse's models, transforms, tests, tables and metadata, which is aimed primarily at ambiguity. The article illustrates this with revenue: if it resolves to one governed dataset instead of forty plausible candidates, the problem largely disappears before the agent has to search. The repo defining the canonical models is also the natural place to enforce that they stay current, which makes the layer the first defense against staleness.

**Step 3: Find the answer.** A correct definition of active users could be present in the data model and properly annotated, and the agent could still miss it because the search space is so vast. The article calls this retrieval failure.

**Step 4: Write the query.** According to the authors, the complexity lies mainly in the ambiguity of the data. Once the question is mapped to specific, up-to-date entities and the correct way to work with them is known, execution and SQL become trivial.